**Q: My understanding is that the process-doc skill in Anthropic's Operations plugin is only for preparing audit paperwork. Is that right?**

No, audits are just part of one of the four situations that the skill is meant for. Its description lists them this way. The first is formalizing a process that lives in someone's head. The second is building a RACI (a matrix of who is Responsible, Accountable, Consulted and Informed) to clarify who owns what. The third is writing a standard operating procedure (SOP) for a handoff or an audit. The fourth is capturing the exceptions and edge cases of how work actually gets done. A team with no audit in view still has three and a half of those reasons to run `/process-doc`.